An Etsy seller who wants listings that buyers in other countries can read needs the title, the description and the 13 tags in those buyers' languages. One Claude marketplace plugin presents these three parts side by side in German, French, Spanish and other languages, whether the job is a single listing or many of them, and it handles messages from buyers too. Its listing tells sellers, "You approve what goes to your shop." The plugin is called Translate Listings for Etsy.